**`name` on a federation rule**

`name` is the slug identifier that an admin chooses for a Claude API federation rule (beta). It consists of lowercase letters, digits and hyphens and runs from 1 to 255 characters. No two rules in an organization may share it: `POST /v1/organizations/federation_rules` answers a duplicate with a 409 error.

```json
"name": "prod-deploy-pipeline"
```